**Supplying rotating credentials to Claude Code**

Credentials that change often, such as short-lived tokens pulled from a vault, can be handed to Claude Code by a script that prints the key. The setting that points Claude Code to that script is `apiKeyHelper`. Its output wins over a `CLAUDE_CODE_OAUTH_TOKEN` value when both exist. It loses, however, to the `ANTHROPIC_AUTH_TOKEN` and `ANTHROPIC_API_KEY` environment variables, which sit higher in Claude Code's authentication precedence.